"Consent required" labels configuration keys of Claude Desktop on third-party (3P) deployments whose bootstrap-delivered values need user approval. A value that a bootstrap server sends for such a key applies only after the user approves it, unless machine-scoped device management set that server's address. The `trustBootstrapDelivery` key overrides this default. No approval is needed for a value set in an MDM profile, in the local configuration file or in the Enterprise Admin Console.